`ingest`, `read`, `maintenance`, `media-erasure`, `verify`, `transcripts` and `review` are the seven endings found on IAM role names in Enterprise Frontier Safeguards (beta) customer-owned storage on Amazon S3. Each role gives Anthropic access to your bucket for one kind of work. A full name has the form `anthropic-efs-<RoleDigest>-<ending>`, in which `RoleDigest` is a 20-character value that belongs to your particular setup.